A value such as `rbac_group_abc123` is a group's tagged ID, and it is how a caller tells the Claude API which group's membership to list. In the List Compliance Group Members endpoint, that string fills the slot between `groups/` and `/members` in the URL:

```
GET /v1/compliance/groups/rbac_group_abc123/members
```

The name of this slot is `group_id`, and it is the endpoint's only path parameter.